**Dropped streams with strict tools or JSON output on a thread**

A dropped stream gets special handling on a Claude message thread (beta) when the request uses a strict tool or a JSON output format. Respond exactly as you would to output that doesn't match your schema. Run none of the tool calls from that response, and don't continue the thread. Send a new request with `"thread": {"type": "create"}` whose conversation skips the interrupted response and has your last message at the end.